For three months, a museum's digital team has kept a cron script that sends Claude one prompt about the collection catalog, saves the reply, and waits for a person to decide the next step. The curators now want something that takes on a cataloging job and works through it autonomously.

Claude Managed Agents is Anthropic's offering for creating autonomous agents, and it matches this goal. The team defines an agent, gives it an environment to run in, starts a session (a running instance of the agent performing a specific task), and streams the responses.

Two details belong in the project plan. Claude Managed Agents is in beta, and its beta header is `managed-agents-2026-04-01`. In the Python SDK, creating the agent goes through the beta namespace, with `client.beta.agents.create(...)`.